**Finding out why Remote Control is blocked in Claude Code**

Several settings can keep Claude Code from pairing a live session with your claude.ai account through Remote Control. An active `ANTHROPIC_AUTH_TOKEN`, `ANTHROPIC_API_KEY`, or `apiKeyHelper` blocks it, and so does a non-Anthropic host in `ANTHROPIC_BASE_URL`, as happens when requests go through an organization's LLM gateway proxy. To learn which cause applies right now, run the command below and read the Remote Control section of its output, which names the current blocker.

```bash
claude doctor
```